**Q: I'm pretty new to this, so sorry if it's obvious. My C# app talks to Claude on Vertex AI, and a `UserProfiles` call blows up with `NotSupportedException`. Did I set up my client wrong?**

Your setup is not the cause. `AnthropicVertexClient`, the Vertex AI client in the Anthropic C# SDK's Anthropic.Vertex package, does not support `UserProfiles` requests. Version 0.7.0 of Anthropic.Vertex, released on 2026-10-20, made the client throw `NotSupportedException` for those requests.

The exception is therefore deliberate: the SDK is telling you that this kind of request is unavailable on the Vertex client. Remove the `UserProfiles` calls from any code path that runs on `AnthropicVertexClient`.